Most expense reports that reach Dario's agent are routine, but a few need real judgment. With the big model he pays too much for the easy ones, and with the small model the tricky ones go wrong. Real agent workloads are usually spiky in difficulty like this, so a single Claude model tier either over-pays on easy tasks or under-delivers on hard ones.

Two model routing patterns on the Claude API address the mismatch. The advisor tool, enabled with the beta flag `advisor-tool-2026-03-01`, runs a cheaper model as the driver and keeps a more capable model on call for tasks the driver can't confidently finish. It works best when a cheap signal gates the consult. Task decomposition splits the job and gives each piece to the cheapest model that can handle it, with a bigger model for planning and judgment.